`GET /v1/compliance/organizations/{org_uuid}/user_preferences`, in beta on the Claude Compliance API, withholds both the "Instructions for Claude" text and the Cowork "Global instructions" text of any member who started moving their account's data into an organization before September 1, 2026 (UTC). The rule holds even if the move didn't finish. Such a member is treated as having set neither value.